**Do images and PDFs count toward the scan limits?**

*Q: Two things. My skill has several screenshots and a PDF manual, so will those push it over the limit in Claude Desktop on 3P? And as the admin, will I see refused uploads in our telemetry?*

No to both. With skill scanning on, Claude Desktop on third-party (3P) enforces size and file type limits on skills and uploaded plugins, but those limits don't cover files that a scan skips. PNG and JPEG images and PDFs are examples of skipped files.

When the app does refuse a skill or plugin under these limits, it explains the reason to the user. It sends no scan record to your OpenTelemetry collector for that refusal, so ask the user what message appeared.